Reading transcripts, review files and file metadata, deleting files and cutting off Anthropic are all within reach of certain people in the AWS account that holds an Enterprise Frontier Safeguards (EFS) bucket for Claude: those who can create IAM roles or hold wide S3 and KMS rights. Weigh this before sharing the account. When one of your roles needs the bucket, such as the Terraform role, avoid one reserved string in its name and path. The bucket policy blocks roles named with it, apart from in-account roles without a path that add the bucket's 20 digest characters and a hyphen. The string is `anthropic-efs-`.